Swapping an outdated dataset for a newer upload can happen while a Claude Managed Agents (beta) session is running, because the set of files is not locked at creation. In Python, where `resource` is the old file's session resource and `file` is the new upload:

```python
client.beta.sessions.resources.delete(resource.id, session_id=session.id)
client.beta.sessions.resources.add(session.id, type="file", file_id=file.id)
listed = client.beta.sessions.resources.list(session.id)
```

Removal, addition and the final check all belong to the session resources API.